Prompt caching on Claude Haiku 5.5 begins at 512 tokens, the model's minimum cacheable prompt length. Claude Haiku 4.5 required 4,096 tokens. A prompt whose size falls between the two thresholds and that sets `cache_control` is cached on Claude Haiku 5.5. Code that already includes `cache_control` gets this behavior from the Claude API without modification.